Turning early documentation on an investigational drug or a new medical device into an initial phase 2 or phase 3 trial protocol is a job that Claude can take on with a sample skill. The skill digests that starting material and, guided by regulatory guidelines, generates the protocol in draft form. Its name is the Clinical Trial Protocol Draft Generation demo skill, and Claude.ai users download it as the `clinical-trial-protocol-skill` ZIP file.